**Why did Rocket.new's CEO say the company stuck with Claude?**

Vishal Virani, CEO and co-founder of the website generator Rocket, pointed to code quality and low hallucination. His words in Anthropic's case study were: "The code quality is up to the mark, very low hallucination—we didn't want to compromise on our solutioning depth by switching to another model." The remark concerns a period when users found Rocket's designs outdated and the team weighed another model for design generation. Rocket had been built on Claude Sonnet 4, and the team's conviction came from what it had already seen in Claude's output. It went on to pursue better visual results with Claude Sonnet 4.5. The assessment is Virani's own.